**Identity token is sorted. What other IDs do I need to collect before running MCP tunnels `setup init`?**

For Workload Identity Federation, which is how `setup init` authenticates, gather these alongside the token:

- `ANTHROPIC_FEDERATION_RULE_ID` holds the federation rule ID.
- `ANTHROPIC_ORGANIZATION_ID` holds the organization ID.
- `ANTHROPIC_WORKSPACE_ID` holds the workspace ID and is optional.

You can leave the service account off your list. The setup component works it out from the federation rule, so `ANTHROPIC_SERVICE_ACCOUNT_ID` isn't required. The token itself goes in exactly one of `ANTHROPIC_IDENTITY_TOKEN_FILE` or `ANTHROPIC_IDENTITY_TOKEN`. These variables apply to MCP tunnels on Claude Platform, a research preview feature; tunnels in Claude Enterprise have their own credentials.